A translation vendor calls Claude directly for some customers, through Google Cloud for others, and through Microsoft Foundry for a third group. It wants one table of models for which its own retry after a refusal can skip the cost of caching a long glossary twice.

The feature is fallback credit on the Messages API: the refusal returns a token, and the retry on another model sends it. One list covers four platforms: the Claude API, Claude Models on Google Cloud (Anthropic managed), Claude Models on Google Cloud (Google managed), and Microsoft Foundry (hosted on Anthropic). On these it is in beta for ten models:

- Claude Fable 5.2, 5.1, and 5
- Claude Mythos 5.2 and 5.1
- Claude Opus 5.6, 5.5, and 5
- Claude Sonnet 5.6 and 5.5

Microsoft Foundry (hosted on Azure) has a shorter list. Send the `fallback-credit-2026-07-01` beta on both requests.